`MERCHANT_REQUIRE_HOST_APPROVAL` controls how staged merchant changes get applied in the retail example of Anthropic's anthropics/commerce-agents repository. A staged change, such as a restock, waits in the portal on a preview card, and by default that card's button is what applies it. Setting the variable to `0` lets an approval given in chat apply the change:

```bash
MERCHANT_REQUIRE_HOST_APPROVAL=0
```